`bedrock-runtime` is an Amazon Bedrock endpoint on which Claude's Messages API streaming is available for all models. Streaming means that the response is delivered incrementally while Claude generates it. The endpoint comes with a caveat about format: what it streams is not plain server-sent events (SSE), the format that the Claude API uses when a request sets `"stream": true`. The caveat concerns how the stream is delivered and removes no Claude model from support.